The buttons on a bowling alley's lane-management screen are huge, built for staff wearing wrist braces. Claude operates that screen to reassign lanes, and the developer sees no need for close-up views. He wonders whether he is paying for an ability the agent doesn't require.

He is, by a modest amount. The computer use toolset `computer_toolset_20260801` includes a `zoom` member, and disabling it with `configs` removes about 410 input tokens of definition overhead. With default members that overhead is about 4,590 tokens on Claude Sonnet 5 and about 4,520 on the other supported models, so the trimmed figures land near 4,180 and 4,110.

To check the saving, he can estimate the request beforehand with the token counting endpoint, once with `zoom` and once without. The response `usage` then reports the exact count for each real request.